**We have one customer-managed key shared across a bunch of Claude workspaces, and I honestly don't know which ones. After a failure event, how do I work out who's affected?**

Build the list from the workspace side, then probe each one:

1. List your organization's workspaces, passing `include_default=true`.
2. Keep those whose `external_key_id` equals the key's ID. In an `external_key.failed` organization webhook event (beta), that ID is `data.id`.
3. In each matching workspace, send a Messages API request using an API key that can act in that workspace.

A `cmek_key_disabled` or `cmek_key_network_blocked` error shows that your key management service (KMS) refuses Anthropic, and `cmek_key_unreachable` shows that Anthropic can't reach it. A success means the key works, or that it stopped working less than an hour ago.